Helping teams get deep insights from their data is the purpose that the Snowflake listing in the Claude marketplace gives for one feature of its server. That feature is support for Cortex Agents, and the product offering it is the Snowflake MCP server. The claim that teams are empowered in this way comes from the listing on claude.com.